**Per-request retry budgets after Claude API refusals**

A per-request retry budget caps how many times one Claude API request is attempted again after it returns `stop_reason: "refusal"`. The request, not the user turn, is the unit to budget for, because a single user turn can yield several refusals. An agent and its subagents are the typical source. A retry should also change something, since the same request sent to the same model usually comes back refused again.